A task that one agent handles effectively needs no workflow. Clear sequential dependencies call for a sequential workflow, which runs steps in a fixed order. Subtasks that can run independently and simultaneously, where finishing faster would help, point toward a parallel workflow. Quality that improves meaningfully with iterative refinement points toward the evaluator-optimizer pattern. These are the answers to the four selection questions Anthropic lists in its March 5, 2026 article "Common workflow patterns for AI agents—and when to use them."